The LetsBot connector gives Claude access to a user's own data on LetsBot, a WhatsApp Business management platform. Six kinds of data are covered: contacts, conversations, messages, labels, bot settings and campaigns. Claude can both read this data and act on it, and it can also turn it into reports.